**Checking product metrics against targets**

Spotting trends in product metrics, comparing the numbers with targets, and drawing out insights that can be acted on are the tasks handled by `/metrics-review`, a slash command in Anthropic's Product Management plugin. Setting goals with OKRs (objectives and key results), designing dashboards, choosing review cadences, and arranging a product metrics hierarchy are covered by a skill in that plugin named `metrics-tracking`.